One shared function builds every tool reply in a car rental comparison app. It was written for the app's custom tools, and now it also answers the clicks and page loads Claude requests on rental websites. Those replies need a field the function never added.

When an application handles browser use calls (`browser_toolset_20260801`) on the Claude API, each `tool_result` must echo the marker found on Claude's `tool_use` block. Add it beside the result's other fields:

```json
{"type": "tool_result", "toolset_name": "browser"}
```

This applies to every result for a browser call, whichever member tool ran (`navigate`, `left_click`, `screenshot` and so on), and also to results marked `is_error: true`. The tool is supported on Claude Opus 4.8 and later, Sonnet 5 and later, Haiku 5.5, and Fable and Mythos models, and is unavailable in Managed Agents.